**Checking roles, seat tiers and blockers as an organization owner**

*Org owner in Claude for Government. Where do I see who has which role, and why some members can't use Claude?*

Both answers are in the admin view of the Claude for Government web portal, the view where owners manage their organization. For roles, open **People** and then **Users**: the page lists every member along with that member's role and seat tier. For the second question, open **Settings** and then **Readiness**, which shows what is blocking members from using Claude. If you are currently looking at your own account, usage, and sessions, you are in the user view, and **Switch to admin view** in the footer takes you back.